**Spans from the Claude API reach my tracing backend fine, yet the message text is never in them. The destination says Full content. Is my collector stripping it?**

Before you debug the collector, consider an organization-level cause. A destination is the OTLP endpoint configuration that the Claude API delivers OpenTelemetry spans to, and **Full content** is one of its content modes. When spans arrive without prompts or responses despite that setting, the organization might have a HIPAA or FERPA data-handling restriction with Anthropic.

This is a possible explanation, not a certain one, so confirm whether either restriction applies to your organization. For HIPAA specifically, API tracing isn't HIPAA eligible, and what HIPAA organizations can export is metadata.